# Choosing a `dmPolicy` for the Claude Code iMessage Plugin

Because the Claude Code iMessage plugin reads `~/Library/Messages/chat.db` directly, its access gate receives every text that reaches the Mac, whichever contact sent it and whichever chat it belongs to. The `dmPolicy` setting decides what happens to texts from senders who are neither you nor on the allowlist, the list of approved phone numbers and Apple ID emails. Three values are available, and this command sets one:

```
/imessage:access policy pairing
```

**If the Mac uses a personal account, keep `allowlist`.** It is the default, and the plugin's ACCESS.md calls it the "Safe default for a personal account." Texts from unlisted senders are dropped silently.

**If very few people have the number, `pairing` is an option.** An unlisted sender gets a pairing code in reply, and their message is dropped. ACCESS.md warns that every contact who texts the Mac will receive one and advises using this policy only when very few people have the number. You then act on each pending code, shown here with the sample code `a4f91c`:

```
/imessage:access pair a4f91c
/imessage:access deny a4f91c
```

The first command approves the code, and the second discards it.

**If only you should reach the assistant, choose `disabled`.** It drops everything except self-chat.

Self-chat means texting yourself from Messages on any device signed into your Apple ID. None of the three values blocks it: it bypasses the gate under every policy and needs no configuration.